**`must be one plain email address`**

`must be one plain email address` is a mail settings error on a self-hosted Claude Managed Agents server, seen in the server log or through the `check-mail` command when setting up risk detection email. It is resolved by writing the address in the form `local@domain`, leaving out any display name. After editing the value, restart the server.